Marco maintains a Model Context Protocol (MCP) tool that converts large video files. Users stare at a blank screen until the conversion ends, so he is thinking of adding a second URL that clients could poll for status.

The streaming response in MCP's Streamable HTTP transport (revision 2026-07-28) already covers this. When a `tools/call` POST arrives, his server can answer with a Server-Sent Events (SSE) stream scoped to that one request. On it, the server may emit `notifications/progress` messages while the work runs, and these must relate to the originating call. The JSON-RPC response comes last, and then the stream closes.

A JSON-RPC notification POSTed by a client follows a shorter path. If the server accepts it, the reply is `202 Accepted` with no body. The core protocol in this revision defines no client-to-server notifications over Streamable HTTP.